An unrecorded certificate authority (CA), old or new, accounts for one certificate in a Claude Enterprise MCP tunnel leak check only under three joint conditions. A leftover-CA case applies, such as an unfinished CA replacement or a return to the old CA; a running proxy might still serve that CA; and you have no record of its fingerprint. With all three met, the Owner revokes no certificate on the tunnel, contacts your Anthropic account team, and checks the tokens anyway.